`client.with_options(timeout=5.0, max_retries=5)` applies a 5-second timeout and five retries to the one Claude API call chained after it. This is how the Anthropic Python SDK handles per-request overrides: the settings hold for that single call, and `client` itself is not mutated.

```python
client.with_options(timeout=5.0, max_retries=5).messages.create(
    model="claude-opus-5-6",
    max_tokens=1024,
    messages=[{"role": "user", "content": "Hello"}],
)
```